The catalog-listings skill of the merchant agent in Anthropic's anthropics/commerce-agents repository marks two limits in its rules on bulk fixes. Price and stock values belong to the pricing and inventory flows and not to listing-content work. A protected field, for which the skill's examples are a compliance note and a tax category, is one that the guardrail holds back.